**Permission errors when a Claude Agent SDK agent works with files**

An agent tries to write or edit a file and gets a permission error. In the Claude Agent SDK for TypeScript, troubleshooting goes to two places. One is the hooks configuration, since a hook can block a call before it runs; the Hello World example's `PreToolUse` hook permits `.js` and `.ts` files only in `custom_scripts`. The other is the list of tools granted to the agent, such as `Write` or `Edit`, which is the `allowedTools` option of `query()`.